**Fixing a typo without bumping the number**

*There's a misspelled word in the system prompt of my Claude Managed Agents agent. It's trivial, so I'd like to patch version 2 and have it stay version 2. Possible?*

No. The agent object is immutable per version, so version 2 keeps the content it was created with, typo included. An update that changes the agent produces a new version, and a one-word correction is still a change. With the Anthropic Go SDK you would call `client.Beta.Agents.Update` with the corrected prompt and read the new number from the `Version` field of the returned agent. Both the misspelled version and the fixed one then belong to the agent's history, which `client.Beta.Agents.Versions.ListAutoPaging` lists.